`monthly_limit` and `used_credits` are the two amount fields of `extra_usage`, the object that describes a spend limit in an LLM gateway's response to Claude Desktop's `GET /api/oauth/usage` request. Both hold the amount times 100, so `50000` is $500.00 and `27140` is $271.40. This applies whatever the limit's period is, so despite its name `monthly_limit` also carries the amount of a daily or weekly spend limit.

```json
"extra_usage": {"is_enabled": true, "monthly_limit": 50000, "used_credits": 27140, "utilization": 54, "currency": "USD"}
```